**We were marked tax-exempt after paying a Claude Team invoice that included tax. What document shows the refund?**

*Our bookkeeper is waiting for a corrected invoice with the tax taken off.*

Look for a credit note instead. On a Claude Team plan purchased directly on the web, when Anthropic refunds part of an invoice after it has been issued, your organization receives a credit note that references the original invoice. A refund of the tax after an organization is marked tax-exempt is one example of such a partial refund.

A corrected copy of the original won't arrive, because Anthropic can't edit or reissue an invoice once it has been issued. Your bookkeeper can match the credit note to the invoice that it references.